**Questions and answers: the Python thread helper and prompt caching**

Message threads are a beta feature of the Claude Messages API. The server holds a conversation for a short time, and each later request sends only what is new. The SDK's thread helper automates the requests.

```python
import anthropic

client = anthropic.Anthropic()

thread = client.beta.messages.thread(
    model="claude-opus-5-6",
    max_tokens=1024,
    cache_control={"type": "ephemeral"},
    system="You are a chemistry tutor.",
)

thread.send({"role": "user", "content": "What is a mole?"})
second = thread.send({"role": "user", "content": "Give me a practice problem."})

for block in second.content:
    if block.type == "text":
        print(block.text)
```

*How many turns does this code send?* It sends two, one per `thread.send` call. Constructing the helper sends nothing.

*What arguments does the helper take?* It takes the same fields that a Messages request does.

*Why is there no beta header or `thread` field?* The helper assembles each request. The first `send` creates the thread, the second continues it, and the beta header is added for you.

*What if the thread has expired by the second call?* The helper replays, meaning that it resends the full conversation in a new create request.

*Does a thread cache my prompt by itself?* No. The top-level `cache_control={"type": "ephemeral"}` is what asks for prompt caching on every turn. Caching begins only once the conversation, with `system` and `tools`, reaches the minimum cacheable length.

*Can I drop `cache_control`?* Yes, it is optional. The second turn would still transmit just the new message. Nothing would be cached, however, unless you add your own cache breakpoints.